**`lib/tools/_files.py` and file layout rules**

`lib/tools/_files.py` is the example of a shared module given by CLAUDE.md, the contributor guide of the Anthropic Python SDK. Code that several tools use belongs in a module like it, not in a private class inside one tool's file. The guide also covers order within a file, which goes by importance: the classes a reader came for are placed at the top, and small internal helpers go at the bottom.